**Q: I installed the MCP TypeScript SDK, so machine-to-machine auth is already switched on, right?**

It isn't. Model Context Protocol (MCP) extensions are opt-in and never active by default, and that includes OAuth Client Credentials (`io.modelcontextprotocol/oauth-client-credentials`), the extension for authenticating without a user present. In the TypeScript SDK, you create a credentials provider and hand it to the transport:

```typescript
import {
  ClientCredentialsProvider,
  StreamableHTTPClientTransport,
} from "@modelcontextprotocol/client";

const provider = new ClientCredentialsProvider({
  clientId: "my-service",
  clientSecret: "s3cr3t",
  expectedIssuer: "https://auth.example.com",
});

const transport = new StreamableHTTPClientTransport(
  new URL("https://mcp.example.com/mcp"),
  { authProvider: provider },
);
```

The `expectedIssuer` value pins the authorization server that provisioned the credentials, so the client refuses to send them to any other. Support for the extension also differs between MCP clients.